While comparing appliance warranties for a shopping app, an agent reads a manufacturer's page and cannot follow the link labeled "Full terms." Earlier in the session, it had opened an address that a shopper typed as `example.com/warranty`.

Both results fit how `web_fetch` works in Claude Managed Agents, which is in beta. The tool opens only URLs that have already appeared in the session through an accepted source, such as a user message. The scheme is optional for this check: an address written without `https://` can count. A link whose visible text is words instead of the URL is different, and `web_fetch` cannot always open it. Text from a previously fetched page counts where the full URL is shown and the page is not a PDF.

The developer can leave shoppers' bare addresses alone and send the terms page's URL in a user message.